Two colleagues compare notes. Nadia runs Claude Code in Ghostty and gets a desktop notification when a task ends. Karl uses a different terminal on his Linux workstation and gets no signal of any kind, though neither has changed a setting.

Both are on the default value of `preferredNotifChannel`, which is `"auto"`. In that mode Claude Code sends a desktop notification when it detects iTerm2, Ghostty, or Kitty. In Terminal.app it rings the bell character only when Terminal's audible bell has been turned off. In any other terminal it does nothing, which explains Karl's silence.

Karl can switch to a value that works everywhere:

```json
{
  "preferredNotifChannel": "terminal_bell"
}
```

With `"terminal_bell"`, Claude Code rings the bell character in any terminal when a task completes or a permission prompt is waiting.